How do you get the arguments in Claude's tool calls to match the schema you wrote? Invalid calls on the Claude API can be answered afterward with an `is_error` `tool_result`, and more-detailed `description` values help during development, but there is also a setting aimed at the schema itself. Put `strict: true` on your tool definitions, and the tool inputs follow your schema. The feature is called strict tool use.